Breadth signals (how many members use Claude) and depth signals (how much they rely on it) in Claude Enterprise analytics are leading indicators that an admin acts on. They show that Claude is being used, but they do not show what that use produced. Seeing what the usage delivers requires pairing these signals with the outcomes of the work itself.